# Worked example: finding out why a shared style guide changed

Suppose several Claude Managed Agents sessions share a memory store (beta) of coding conventions, and the memory at `/preferences/formatting.md` no longer says what the team wrote. Each change to a memory is saved as an immutable version, so the history can be inspected with the Python SDK. Here `client` is the SDK client, `store` is the shared store and `mem` is the changed memory.

The first call asks for the store's version history, filtered to this memory through `memory_id`. The order is newest first, so index 1 holds the version just before the latest.

```python
versions = client.beta.memory_stores.memory_versions.list(
    store.id,
    memory_id=mem.id,
)
for version in versions:
    print(f"{version.id}: {version.operation}")

version_id = versions.data[1].id
```

The loop prints each version's `id` and `operation`. Reading the earlier text takes a second call, which returns the same fields along with the complete `content` body (named `Content` in the C# and Go SDKs).

```python
version = client.beta.memory_stores.memory_versions.retrieve(
    version_id,
    memory_store_id=store.id,
)
print(version.content)
```

No restore endpoint exists, so rolling back means writing that text to the memory again:

```python
client.beta.memory_stores.memories.update(
    mem.id,
    memory_store_id=store.id,
    content=version.content,
)
```

Past versions might be deleted after 30 days, though recent versions of a live memory are always kept.

The last step is prevention. In this example every session had attached the store with `read_write` access, including those that merely consulted the style guide. Sessions that only read shared reference material don't need `read_write`, so the team switches them to `read_only`. With write access limited to sessions that actually add memories, it is also easier to see where the store's growth comes from.